**Planning sheet: permissions for winding down a project's workspace**

A project on Claude Platform on AWS is ending. Before the work starts, match each task to its IAM action in the `aws-external-anthropic` namespace.

*Stopping and archiving.* Each of these is a `POST` to a sub-path with a dedicated action. `/v1/messages/batches/{id}/cancel` needs `CancelBatchInference`, `/v1/sessions/{id}/archive` needs `ArchiveSession`, and `/v1/agents/{id}/archive` needs `ArchiveAgent`, all Data events in CloudTrail. `/v1/organizations/workspaces/{id}/archive` needs `ArchiveWorkspace`, a Management event.

*Finding the telemetry exports.* A telemetry destination exports telemetry from workspaces. List destinations with `ListAccountTelemetryDestinations` (`GET /v1/organizations/telemetry_destinations`), open one with `GetAccountTelemetryDestination` (`GET .../{id}`), see its workspaces with `ListAccountTelemetryDestinationWorkspaces` (`GET .../{id}/workspaces`), and test it with `TestAccountTelemetryDestination` (`POST .../{id}/test`). The project's workspace ARN has no effect on these account-scoped actions, so use `Resource: "*"`.

*Detaching the workspace.* When the destination's **Workspaces** option is **Selected**, `DELETE /v1/organizations/telemetry_destinations/{id}/workspaces/{workspace_id}` needs `RemoveTelemetryDestinationWorkspace`. An **All except** list is changed with `UpdateAccountTelemetryDestination` (`POST /v1/organizations/telemetry_destinations/{id}`). That action and `CreateAccountTelemetryDestination` (`POST /v1/organizations/telemetry_destinations`) are account-scoped, require `Resource: "*"`, and belong only with principals trusted with the whole organization's telemetry, since a destination can export from every workspace in every region.

*Other removals that `Delete*` misses.* `DELETE /v1/organizations/external_keys/{id}` is authorized by `DisableKey`, and `DELETE /v1/skills/{id}/versions/{version}` by `UpdateSkill`.